To see roles that fit what they want, users of the Recruiter BFF plugin for Claude can request a job scan whenever they choose. The scan draws on their watchlist, their company job site searches and their saved searches, and the results are filtered by the user's preferences before the matches are displayed. This on-demand scan is the job of the find-jobs skill.